**Deleted-text announcements in Claude Code's screen reader mode**

Claude Code's opt-in screen reader mode announces the text you remove when you delete a word or a line with a text editing shortcut. The shortcuts covered are:

* Word deletion: `Ctrl+W` or `Alt+D`, plus `Option+Delete` on macOS and `Ctrl+Backspace` on Windows
* Deletion to the start of the line: `Ctrl+U` or `Cmd+Backspace`
* Deletion to the end of the line: `Ctrl+K`